The list, retrieve, and messages endpoints under `/v1/compliance/apps/sessions/local` share their availability errors. These Compliance API endpoints serve sessions from Claude Enterprise users' machines. When the parent organization does not have local sessions available, each of the three answers 404 with the message `Local sessions are not available.` When session listings or captured content are temporarily unavailable, the status is 503 instead.